Claude Code begins its system prompt with an attribution block holding the client version and a prompt fingerprint. Leaving that block out takes the environment variable `CLAUDE_CODE_ATTRIBUTION_HEADER` with a value of `0`. The removal is not always complete, because some direct-connection setups still include the block on the classifier requests of auto mode. Dropping or keeping it makes no difference to caching when Claude Code connects directly to the Anthropic API.

```json
{
  "env": {
    "CLAUDE_CODE_ATTRIBUTION_HEADER": "0"
  }
}
```